**What the testing-strategy skill covers and skips**

The testing-strategy skill in Anthropic's Engineering plugin divides code into what deserves test coverage and what does not. Under the heading "What to Cover", it says to focus on five areas: business-critical paths, error handling, edge cases, security boundaries and data integrity. It then names three things to skip: trivial getters/setters, framework code and one-off scripts. The getters and setters it excludes are only the trivial ones.